Where do a permission policy and a per-tool switch go when an agent is defined in Claude Managed Agents? Both sit in the same hash. The policy goes under `default_config`, and anything specific to one tool goes in that tool's element of the `configs` array. The hash is an entry in the agent's `tools` list, and its `type` is `agent_toolset_20260401`, which gives the agent the agent toolset. In Ruby it is passed to `client.beta.agents.create`, in the SDK's beta namespace.

```ruby
toolset = {
  type: "agent_toolset_20260401",
  default_config: {permission_policy: {type: "auto"}},
  configs: [
    {name: "web_fetch", enabled: false},
    {name: "web_search", enabled: false}
  ]
}
# pass as tools: [toolset] to client.beta.agents.create
```